**Checking whether a policy has disabled Claude in Chrome**

If Claude in Chrome isn't available, an organization's policy may have turned it off. Claude Code can report this and identify the policy key by name. The check was introduced on December 18, 2026, when version 2.1.353 added a dedicated Claude in Chrome section to the output of `claude doctor`.

```bash
claude doctor
```